Content blocks that you prepare yourself stay intact when Claude cites from them, provided you send them as a custom content document. Material sent as plain text is handled differently: the Claude API divides it into sentences. PDFs end up as sentences too, after the API has extracted their text. This per-format treatment, which decides the smallest unit that can be referenced, is the chunking stage of the citations feature.